**Skills that use `deadlines.yaml`**

`deadlines.yaml` is the ledger kept by the `/deadlines` skill in the legal-clinic plugin (anthropics/claude-for-legal), and other skills in the plugin draw on its deadlines. `/status` reads the file for the relevant case and includes upcoming deadlines in its output. `/semester-handoff` reads it to identify all active deadlines across departing students' cases, and each handoff memo carries them forward. If formal review is enabled, `/supervisor-review-queue` gives priority to deadlines near their cutoff.